Two products at a publishing startup have moved to newer models: the manuscript editor runs on Claude Fable 5.2 and the fact-checking tool on Claude Opus 5.6. When either model declines a request, the developer would like the previous release in the same line to answer, and she is unsure whether that is allowed.

Both choices are permitted fallback models, meaning they are valid in a `fallbacks` list or in a retry that redeems fallback credit.

| Requested model | Permitted fallback models |
| --- | --- |
| Claude Fable 5.2 | `claude-fable-5-1`, `claude-opus-5`, `claude-opus-4-8` |
| Claude Opus 5.6 | `claude-opus-5-5`, `claude-opus-5`, `claude-opus-4-8` |

The two extras don't cross over: `claude-opus-5-5` is not permitted for Fable 5.2, and `claude-fable-5-1` is not permitted for Opus 5.6. On Amazon Bedrock and Claude Models on Google Cloud (Google managed), Claude Fable 5.1 accepts only credit from a `cryptanalysis` refusal.